**Where do I say which tunnel the certificate is for?**

I'm looking at the JSON body for registering a CA cert through the Claude Admin API and only see a field for the PEM. Should I add the tunnel ID next to it?

**Answer:** The tunnel ID goes in the URL. Create Tunnel Certificate has a path parameter named `tunnel_id`, a string containing the ID of the Tunnel. For a tunnel with the ID `tnl_01Hx9Kp2RtQvMn3sWbYdLcF8`, the request line is:

```
POST /v1/organizations/tunnels/tnl_01Hx9Kp2RtQvMn3sWbYdLcF8/certificates
```

The body carries `ca_certificate_pem`, and the response echoes `tunnel_id` back so you can confirm the match. This beta endpoint is deprecated and will be removed after a migration window. New integrations belong on `/v1/tunnels` on the Claude API.